**Q: New to this. The On-Call Kit setup has an "Interview" phase, but what are the humans being asked to decide?**

Interview is Phase 2, where people settle the operating rules. In the fictional web-shop example in Anthropic's oncall-kit repository it took about 20 minutes. The team set paging thresholds from suggestions mined out of past incidents, accepting the one for decline rate and tightening the one for latency. Both routing conflicts flagged in the previous phase were resolved in favor of who actually responds. Deploy windows were bound to the release channel, and the read-only guarantee was confirmed. The output of the phase is a completed `ONCALL.md`.